**Q: The dated tool names confuse me. Which Ruby SDK release added which text editor, code execution and web fetch tool in 2025?**

Here is the order in which the Anthropic Ruby SDK added them:

- Version 1.2.0 (2025-07-18) added the `text_editor_20250429` tool.
- Version 1.4.0 (2025-08-05) added the `text_editor_20250728` tool.
- Version 1.8.0 (2025-09-02) added the code-execution-2025-08-26 tool and input schemas.
- Version 1.9.0 (2025-09-10) added the `web_fetch_20250910` tool.

The date inside a tool's name is not always the date of the SDK release. `text_editor_20250429` reached the Ruby SDK on 2025-07-18, for instance, while `web_fetch_20250910` arrived on the date in its name. Version 1.9.0 is the first release that follows all four additions.